**Request parameter versus workspace default for inference geography on Claude Platform on AWS: what's the order?**

There are three steps. When a request sets `inference_geo`, that value picks the geography where inference runs. When the request omits it, the workspace's `default_inference_geo` applies, provided one is configured. With neither in place, the request uses `global`, which can route to any Anthropic-operated data center worldwide at standard pricing.

`default_inference_geo` is one of two workspace-level inference geography controls on Claude Platform on AWS, and the other is `allowed_inference_geos`. The request parameter has a model condition: Claude 4.6 and later models support `inference_geo`, while requests that send it to earlier models return a 400 error. US inference carries a 1.1x pricing multiplier.